A payroll run booked to the wrong month, or a payroll journal still waiting to be posted, is usually what explains a gap between what was paid and what the ledger shows. The test adds net pay, employer taxes and contractor wages, then sets the sum against the ledger's payroll expense lines for the month. Any difference above 0.50, measured in the business's currency, is treated as a reconciliation item. Claude is given this test in Step 5a of the month-end-prep skill, from Anthropic's Small Business plugin.